Deployment-time checksum verification is one of two integrity controls for enterprise Agent Skills on Claude Platform. The organization computes a checksum for each Skill that has been reviewed, then verifies that checksum when the Skill is deployed. Signed commits are the second control. They are used in the repository that stores the Skills, and their job is to ensure provenance, meaning where a change came from.